**`load_tokens()`, `save_tokens()` and other parts left to you**

In Anthropic's Python refresh sample for Linked billing (Claude Platform OAuth, beta), these functions are stubs that you implement for your secret store. `ConnectionTokens` is the sample's record of a customer's tokens.

```python
def load_tokens(connection_id: str) -> ConnectionTokens:
    raise NotImplementedError("Read the tokens from your secret store.")

def save_tokens(connection_id: str, tokens: ConnectionTokens) -> None:
    raise NotImplementedError("Write the tokens to your secret store.")
```

Three more things are yours: a lock that all replicas share, waiting and resending after a `429` or a `503` refusal (the sample reports these as errors), and pausing other customers' refreshes on every replica after a lost refresh.